**Where people outrank the API in Claude Tag**

An integration built on the Claude Tag API, a beta for Claude Enterprise organizations only, shares control of Slack channels with the people who use and administer them. In four cases a human action decides the outcome.

The first concerns the reply mode, the `reply_mode` setting that governs how Claude takes part in a channel. An integration can store `{"type": "mention_only"}`, but a person who later picks a different mode in Slack or in claude.ai replaces that value. Claude Tag read-only mode doesn't prevent this, so a stored mode can differ from the last one that the integration wrote.

A second case is a choice that was never stored. Someone may have selected a mode in Slack before the channel was set up, for example. The channel's JSON then shows `null` for `reply_mode`, yet Claude follows the person's selection, and a subsequent read can return that mode where `null` used to be.

Third, certain channels have no ability to store a reply mode. A channel stored under an Enterprise Grid's ID can be one of them. Whatever people choose in Slack remains the mode for such a channel.

The last case involves `environment_id`, the setting for where sessions run. A restricted pool is a self-hosted runner pool open to only some members. Moving a channel or workspace onto or off one is done by an organization owner in claude.ai. The API answers `400` with `runner_pool_restricted` when a request tries to put a level on a restricted pool, or tries to change or clear the environment of a level that is already on one.